Remove Federation Rule Workspace is the Claude API endpoint that removes a workspace from a federation rule. Its path carries two IDs, `{federation_rule_id}` for the rule and `{workspace_id}` for the workspace:

```
DELETE /v1/organizations/federation_rules/{federation_rule_id}/workspaces/{workspace_id}
```

It requires an OAuth access token with the `org:admin` scope and does not accept Admin API keys. Among the Federation endpoints it is the only one that uses DELETE, since all the others use GET or POST.